**Someone told me Benchling's co-founder said scientists lose half their time to data chores. Is that the number?**

The figure is lower. Ashu Singhal, co-founder of the biotech R&D platform Benchling, said: "Up to 25% of scientists' time is spent on capturing and aggregating data." He added that it is "Time that could be spent on actual science." Anthropic's case study on Benchling's use of Claude describes the chores involved. Researchers at universities and at advanced biopharma companies still transcribe results by hand, aggregate data in spreadsheets and check analyses line by line.